Only about 30% of accessibility issues are caught by an automated scan, by the estimate of a skill in Anthropic's Design plugin. The scan is step one of five. It is followed by navigating with the keyboard alone, testing with the screen readers VoiceOver and NVDA, verifying color contrast, and zooming to 200% to check whether the layout breaks. The estimate and the sequence both come from accessibility-review, the WCAG 2.1 AA audit skill in the knowledge-work-plugins repository.